**Q: In the original MCP tasks design, does the server hand back a task ID, or do I make one up myself?**

In SEP-1686 (Tasks), the client makes it up. That Model Context Protocol proposal, created 2025-10-20, introduced the task primitive and the task ID, an identifier used to query a request's state and results later. Its authors chose to have clients generate those IDs rather than having servers assign them.

SEP-1686 is Final and is kept as a historical record of the experimental tasks feature in the `2025-11-25` specification, so protocol changes made after finalization are not reflected in it. The draft specification moves tasks out of the core protocol into the `io.modelcontextprotocol/tasks` extension (SEP-2663). Check the current specification before building on this behavior.